Changing the role of a service account that already has an explicit membership in a workspace can be done by adding it to that workspace again with a different `workspace_role`. The role in the new request overwrites the one it held before. In the Claude API, this replacement behavior belongs to Add Workspace To Service Account, which is `POST /v1/organizations/service_accounts/{service_account_id}/workspaces` and needs an `org:admin` OAuth access token.